**Starter script: 10-second sync, log-only deletions**

*Need a Python worker that syncs memory at most every 10 seconds, never actually deletes, and handles Ctrl-C. Code, please.*

This runs a self-hosted Claude Managed Agents (beta) worker with the Python SDK. Create `/workspace` before you start it.

```python
import asyncio
import contextlib
import os
import signal
from anthropic import AsyncAnthropic
from anthropic.lib.environments import EnvironmentWorker


async def main() -> None:
    environment_key = os.environ["ANTHROPIC_ENVIRONMENT_KEY"]
    environment_id = os.environ["ANTHROPIC_ENVIRONMENT_ID"]
    async with AsyncAnthropic(auth_token=environment_key) as client:
        worker = EnvironmentWorker(
            client,
            environment_id=environment_id,
            environment_key=environment_key,
            workdir="/workspace",
            memory_sync_interval=10,  # seconds
            memory_sync_deletions="log_only",
        )
        task = asyncio.create_task(worker.run())
        loop = asyncio.get_running_loop()
        for signum in (signal.SIGINT, signal.SIGTERM):
            loop.add_signal_handler(signum, task.cancel)
        with contextlib.suppress(asyncio.CancelledError):
            await task


asyncio.run(main())
```

The environment key serves as the client's `auth_token` and is also passed to the worker. `SIGINT` and `SIGTERM` cancel the task, and the resulting `CancelledError` is suppressed. With `"log_only"`, deletions from the store are logged instead of made.